**A conversation before publishing: "Should we use Include your connectors?"**

Two engineers are about to publish an OAuth app for Signing in with Claude, a beta service. Their listed connector is meant to offer **Continue with Claude**, a dialog box in Claude that lets people sign up while adding the connector.

**Mara:** The Console's publish dialog box shows **Include your connectors**. What does it get us?

**Tom:** Anthropic can turn on the sign-up dialog box as soon as it approves the app. The option might not appear every time, and it comes with a condition: we include connectors only if our login page can show the Claude sign-in button to everyone at that moment.

**Mara:** We can. So I select them and submit?

**Tom:** Test each connector first. Then, before submitting, pick up to 10 whose servers use this app's client ID. The Console sends them right after the app.

**Mara:** One connector has no test button on the app's **Settings** tab.

**Tom:** Check its listing. It has to be published and **Verified**, with no more than one server address, and **Authentication requirement** set to **Always required**. Check your own account too: one Claude account needs Console Admin plus a role that manages the listing.

**Mara:** It lists two server addresses. I'll leave it out for now. And after we submit?

**Tom:** The button goes out to everyone once the app reads **Active**. Then we read each connector's status separately, since Anthropic can approve the app and still not approve a connector.